**Q: Our pipeline searches, opens twenty results, discards most, and keeps three. Claude reads all twenty along the way. Is that just the price of agents?**

It doesn't have to be. Programmatic tool calling on the Claude API runs a chain of tool calls from code, so the intermediate outputs stay out of Claude's context and only the filtered result enters it. Your case fits, because the discarded results don't matter to the final answer. The feature's documentation reports 24% fewer input tokens on agentic search benchmarks, along with a higher score. That figure is directional and comes from those benchmarks, so measure your own workload. The condition to check is whether the intermediates are truly disposable, since the lever targets chains where only the end result counts.